**A nearly year-old, missing or exposed refresh token**

Several situations in Claude Platform OAuth (beta) Linked billing share one fix when the customer's connection has a refresh token. The token may be nearing its 1-year expiry, may be missing from your storage, or may have leaked. The response to your code exchange may have been lost. You may have switched your app's operator service account while using that customer's OAuth tokens. Each case is resolved by linking the customer again, which means unlinking an active connection and getting a new approval.